**Q: I've worked through Anthropic's Agent SDK workshop and want to build my own agent, but I have no ideas. Does it suggest anything I can make without writing new tools?**

Yes. The Agent SDK workshop (anthropics/agent-sdk-workshop) offers ten one-line agent ideas that work with its existing tool library: Onboarding buddy, Deal desk, QBR prep, Internal help desk, Release notes writer, Runbook auditor, Meeting debrief, Escalation router, Postmortem assistant and Vendor review.

Each idea is mapped to tool categories, the groups of tools that you already have in the workshop: `knowledge`, `schedule`, `memory`, `support`, `code` and `ops`. Each is also mapped to one or two sub-agents, chosen from `researcher`, `verifier`, `classifier`, `writer` and `summarizer`. All ten ideas use the `knowledge` category.